**Q: If I add a new tool via `build-connector`, I'd expect the usual approvals in close-month to keep applying. Is that so?**

That's correct. `build-connector` is the skill that Anthropic's Small Business plugin offers when an owner wants to use a tool that isn't connected or listed. After the connection exists, the tool becomes part of the close-month skill in the same way as any other optional connector, and the same approval gates apply. In close-month, those gates include the owner's sign-off on the close before the forecast starts and the owner's approval before the packet is sent to an accountant or anyone else.